**Why a Claude chat app can appear frozen**

A user types "What is quantum computing?" into a chat app, and the reply area shows three dots for as long as half a minute. The delay comes from how the request is handled: Claude may need anywhere from 10 to 30 seconds to write an answer, and the app's server forwards nothing to the client before the full answer is in hand. This wait-for-everything pattern is the standard response mode, meaning a request made without streaming enabled.